**Q: I'm building a tutor that checks university-level math proofs. Correctness matters more to me than the bill. Which Claude starting strategy fits?**

Capability-first, which means implementing on Claude Opus 5.6 and optimizing for efficiency later. It is intended for complex tasks where intelligence matters most, and your project matches it twice: it is a mathematical application, and accuracy outweighs cost.

The full list of cases that suit this approach is:

- Complex reasoning tasks
- Scientific or mathematical applications
- Tasks requiring nuanced understanding
- Applications where accuracy outweighs cost considerations
- Advanced coding and high-autonomy agentic work

After you optimize your prompts and evaluate performance on Opus 5.6, you can try a more efficient model or a lower level of effort, the parameter that trades intelligence for speed and cost.